**Q: How did League keep its automatic prompt-rewriting project reviewable, and how big did it get?**

League CEO Dan Galperin described two stages in building the system, which reads the scores of League's AI agents and rewrites a failing agent's prompt. It began with an exploratory session with Fable running parallel agents to work out what to build. That session produced the biggest transcript anyone at League has on disk.

Implementation followed, and League deliberately broke it into eight stacked pull requests so that each layer could be reviewed on its own "instead of landing as one unreviewable blob." All eight merged. By Galperin's count, they came to roughly 48,000 lines across 271 files.